**`CLAUDE_CODE_GIT_BASH_PATH` before v2.1.219**

`CLAUDE_CODE_GIT_BASH_PATH`, the variable that selects a Git Bash executable for Claude Code on Windows, behaved differently before v2.1.219. Claude Code took any existing file at that path as its shell and did not check the file's name. When the path didn't exist, it exited at startup with `Claude Code was unable to find CLAUDE_CODE_GIT_BASH_PATH path`. Later versions accept only `bash.exe`, `sh.exe`, `bash`, or `sh`, and fall back to auto-detection with a warning for a wrong name or missing path.